A trademark triage can turn up intrinsic bars, similar marks, or nothing at all because no database was searched, and each outcome calls for a different follow-up. Closing every output with concrete next steps, sorted by which outcome occurred, is a standing instruction to Claude in the `/ip-legal:clearance` skill. That skill belongs to the ip-legal plugin, also called IP Counsel, in Anthropic's claude-for-legal repository on GitHub, and it produces a first-pass flag list rather than a clearance opinion.